# Design note: revisiting Claude Enterprise spend controls for unified Claude

**Context.** Existing spend controls date from when chat and Claude Cowork were separate and a member began in one or the other. Unified Claude merges them. All conversations open in one place, and a conversation becomes agentic work (Claude running code or handling files and returning finished output) whenever the task requires it.

**What stays the same.** Claude Enterprise pricing remains usage-based, so spend follows how members use Claude.

**What may change.** Some agentic tasks consume more tokens than a quick chat, depending on the task. Spend may therefore move, which is the reason to review the controls now. The thing being budgeted is a single blend of chat and agentic work, determined by what members ask Claude to do.

**Approach.** Use the usage and spend data already in the account as a baseline, then follow how spend develops after the move. The data can be viewed in Analytics and on the Usage page or pulled into the organization's own tools.

**Questions to answer first.** Five questions show what could shift:

1. How much does the organization spend on Claude?
2. How is that spend distributed among members?
3. How agentic is the work?
4. What is the spend going toward?
5. Is anyone reaching a spend limit?

For the fourth question, members can be asked directly. Surveys are short questions that an admin writes in Analytics and that members answer from within Claude.

**Outcome.** The answers indicate which controls need adjusting and which can be left as they are.